**Claude Code theme: token names for the picker highlight, the permission prompt border and the memory indicator?**

They are `suggestion`, `permission` and `remember`, in that order. The highlight on the selected item in a picker comes from `suggestion`, which also colors autocomplete suggestions, so changing it affects both. The border of a permission prompt uses `permission`. Indicators for memory and for `CLAUDE.md` take their color from `remember`.

All three belong in the `overrides` map of a custom theme, a JSON file in `~/.claude/themes/`:

```json
{
  "base": "light",
  "overrides": {
    "suggestion": "ansi:cyanBright",
    "permission": "#d97706",
    "remember": "rgb(124,58,237)"
  }
}
```

Any token missing from the map falls back to the preset named in `base`.